Subagent definitions that have outgrown the command line can be kept in a JSON file and read from there, provided Claude Code is v2.1.281 or later and runs in non-interactive mode. Hand the file's path to `--agents` in place of the inline JSON object:

```bash
claude -p --agents ./agents.json "Review my changes"
```

Here the definitions come from `./agents.json`. Trying the same thing in an interactive session fails, since Claude Code refuses a path for `--agents` there.